Governance that happens in review cycles is often inconsistent, according to Anthropic, and it traditionally depends on people reading every line of code. The alternative enforces governance at the moment the AI acts, using hooks as approval gates. Review is carried out in layers by agents, and humans keep the review of regulated and critical code. That arrangement is the Deploy stage described in Anthropic's August 2026 playbook on the AI-native software development lifecycle (SDLC).